**Analyze, then refactor: two turns in one Python Agent SDK session**

To have an agent analyze an auth module and then refactor it to use JWT, with the second request seeing everything from the first, send both prompts within one session of the Python Claude Agent SDK. The code below allows the `Read`, `Edit`, `Glob` and `Grep` tools through `ClaudeAgentOptions` and loops over `receive_response()` after each prompt. Both turns share context because they run on a single `ClaudeSDKClient` instance.

```python
import asyncio
from claude_agent_sdk import ClaudeAgentOptions, ClaudeSDKClient


async def main():
    options = ClaudeAgentOptions(allowed_tools=["Read", "Edit", "Glob", "Grep"])

    async with ClaudeSDKClient(options=options) as client:
        # Turn 1
        await client.query("Analyze the auth module")
        async for message in client.receive_response():
            print(message)

        # Turn 2, same session
        await client.query("Now refactor it to use JWT")
        async for message in client.receive_response():
            print(message)


asyncio.run(main())
```